**Q: Which API calls manage the plugins Claude loads in Slack through a Bundle?**

Use the Bundle plugins endpoints of the Claude Tag API (beta, Claude Enterprise organizations only). They get and update the plugins of a Claude Tag Bundle, which gives Claude tools in the Slack channels and workspaces it's attached to. The API reference lists them under `organization/claude_tag/bundles/plugins`. In the Python SDK:

```python
client = anthropic.Anthropic()
bundle_id = "capp_011CZkZjLP1cWxj5EtMmdgbq"

current = client.beta.organization.claude_tag.bundles.plugins.retrieve(bundle_id)

client.beta.organization.claude_tag.bundles.plugins.update(
    bundle_id,
    plugin_ids=[*current.plugin_ids, "plugin_01Mr2wP7sU3aJ8vX5cY6nS9t"],
)
```

The `update` call replaces the entire list, so this example sends the freshly read IDs plus the new one. Reading needs `read:claude_tag` and updating needs `write:claude_tag`. Uploading a plugin or changing its contents belongs to the Plugins API.